**Spotting money that moves in circles between accounts**

Circular flows, mule accounts and layering show up in how accounts connect, so the Claude Cookbook fraud review agent (Claude Managed Agents, MongoDB Atlas) follows links from sender to recipient with MongoDB's `$graphLookup` stage. The traversal starts at one account, uses a `max_depth` of 4 unless the handler is given another value, and produces a summary of the ring. The agent supplies only the starting account, as the Python wiring shows:

```python
"detect_fraud_ring": lambda inp: tool_detect_fraud_ring(coll, inp["account_id"]),
```

The custom tool exposing this traversal is `detect_fraud_ring`.